**How a Claude API request says which skill to fetch**

To pick out one skill, a request to the Claude API's beta Get Skill endpoint puts the skill's unique identifier in the URL path, directly after `/v1/skills/`. That identifier is a string whose length and format are not fixed and may change over time. Its name is `skill_id`, and `GET /v1/skills/{skill_id}` has no other path parameter.